**Checks before acting on past Managed Agents events**

Working from history instead of the live stream, a Claude Managed Agents client has to ask whether each custom tool call is both approved and still open. Has the call's thread ended, or does the call have a result that came from somewhere other than your client? Then it closed, and the tool should not be run. Is there a confirmation for it? In `events.list()`, that `user.tool_confirmation` counts on one condition, which is the presence of `processed_at`.